A forum's moderation tool sorts user posts into fixed categories. Nearly every post comes back labeled, but an occasional one finishes as a success with no data, and the developer wants her code to tell why.

She built the tool on the TypeScript Agent SDK with structured outputs. A result message can have `subtype: "success"` while `structured_output` is `undefined` (`None` in Python), meaning that no validated output exists. One cause is a request that Claude declined. Code detects this by checking the result message's `stop_reason` for `"refusal"`:

```typescript
if (result.structured_output === undefined && result.stop_reason === "refusal") {
  console.error("Claude declined this request");
}
```

Here `result` is the result message. Whatever the reason, her application should treat the missing output as a failure. The other cause to check is a schema that no output can satisfy.